Cloud API connectors in Claude Tag, for providers such as AWS and GCP, should use a dedicated IAM principal. The admin creates that principal specifically for the agent and gives it the narrowest policy that covers the work. The principal becomes Claude's account in the cloud provider, and Claude can never exceed what its credential allows.